**Q: My agent in Claude Managed Agents launched a workflow. I figured the agents inside it are just subagents, so it can message them afterward. Right?**

That's a mix-up between two mechanisms. A workflow is a program the agent writes to run many agents in phases and combine what they produce, and the server executes it in the background as one workflow run. Each thread in the run is readable, so you can inspect what an agent did. The agent can't send follow-up messages to those threads, though, and the server archives every one of them by the end of the run. Follow-ups are a subagent capability: a subagent's thread stays available until you archive it. Both belong to the multiagent orchestration beta.